A gateway sitting in front of the API must forward the `anthropic-beta` header when an anthropics/commerce-agents deployment sets `clear_tool_results_above_tokens` to have the server clear old tool results. The header is produced from the SDK's `betas` parameter, which the runtimes fill on every request that carries the field. With the Bedrock Invoke API the value appears in the body's `anthropic_beta` list as well. The beta name being passed is `context-management-2025-06-27`.